A cloud administrator at a shipping firm is cataloguing AWS resources by their Amazon identifiers. In the listing of agent memory from Amazon Bedrock, she files one such value under permission roles, and her import script crashes on a row where the value is missing.

Both problems concern the `resource_arn` field returned by List Memory Stores (Amazon Bedrock), the beta Claude API endpoint `GET /anthropic/v1/memory_stores`. A memory store is a named Managed Agents resource that attaches to a session. Its `resource_arn` is the ARN, the AWS identifier, of the memory store itself and not of an IAM role. The value never changes, so she can record it once. It is at most 512 characters long, which sets the width of her column. For a store that was created without one, the field is null:

```json
"resource_arn": null
```

Her script has to accept that case.